**Q: When should I route agents through a publish/subscribe layer?**

A: Use it for event-driven pipelines where the workflow emerges from events rather than a predetermined sequence, and where the agent ecosystem is likely to grow. That is Anthropic's recommendation for the message bus pattern in its April 10, 2026 post "Multi-agent coordination patterns." A message bus is a shared communication layer where agents publish events and subscribe to them. The post introduces it as a response to scale: as the agent count increases and interaction patterns grow complex, direct coordination between agents becomes difficult to manage.